**How tear-sheet data is retrieved**

Filling a company tear sheet can call for financial data, market data, company information, consensus estimates, earnings transcripts, M&A transactions and business relationships. In the third step of its workflow, S&P Global's tear-sheet skill (GitHub repository anthropics/financial-services) directs Claude to obtain these through structured tools covering each of those categories. The tool set goes by two names: the S&P Global MCP tools and the Kensho LLM-ready API.